A youth soccer league's scheduling tool wants to confirm, before a coach edits the fixtures, that the coach's login is still good. Its developer plans to reuse renewal code written for a Claude billing integration.

Signing in with Claude (a Beta Service) handles this with a refresh, which an app sends when it needs a current ID token, for example to check that the person's access hasn't ended. The refresh is a token request to `https://auth.claude.com/v1/oauth/token` that includes, along with client authentication:

```
grant_type=refresh_token
refresh_token=<the stored refresh token>
```

The app has a refresh token only if the sign-in included `offline_access`.

The billing code needs review first. Those refresh rules cover billing connections only, and sign-in replaces them with its own. For example, each sign-in refresh replaces the `refresh_token` with no grace period.